**Q: My colleague says "Not copied to your storage" can only be cleared by Anthropic. True? It's showing for our EFS workspace on Claude Platform on AWS.**

Your colleague is mistaken: that status is one you can fix in the Claude Console. When **Cases, transcripts** on the Workspaces page reads **Not copied to your storage** for an Enterprise Frontier Safeguards (EFS, beta) workspace, do this:

1. Go to the workspace's Data retention page at platform.claude.com/data-controls/retention.
2. Under **Safety Case and Transcript storage**, the setting for where Anthropic sends Transcripts and Safety Cases for your team to read, select your bucket.
3. Click **Save**.

Your Anthropic account team is needed for different symptoms: the **Cases, transcripts** entry is missing altogether, or it shows another bucket. Contact them before sending real traffic in those cases.